**Could a harmless countdown message from my own agent harness look like an attack to Claude?**

On some Claude models it can. A last-call message or an elapsed-time clock is a signal, text your harness shows the model so it can pace itself. Some models read harness text that sits inside a tool result, or comes straight after one, as a possible prompt injection, meaning untrusted content trying to issue instructions. The behavior is specific to the model, so a placement that works on one isn't proven on another. Before adding any signal the model sees, read the migration guidance for the exact model you're targeting, and then check the change on your eval.